**A fixed floor and a moving floor for Claude analytics queries**

One limit on historical queries never changes: January 1, 2026. Another moves forward daily: 456 days before the present. Whichever of the two is more recent marks the earliest `starting_at` that Claude Platform's beta Usage and Cost Analytics API allows, since both conditions hold together. Send the value in RFC 3339 form with a UTC offset, for example `2026-09-01T00:00:00Z`. That start is inclusive, and the matching `ending_at` is exclusive.